**Q: How do I make srt reject requests whose Host header names somewhere other than the server they're going to?**

Use `network.requireHostMatch` in the Anthropic Sandbox Runtime (srt). With it, the proxy answers 421 to a request whose Host header, TLS server name or absolute-form authority (the host part of a full URL used as the request target) does not name the host and port the request is sent to. The port counts as well as the host.

The 421 is sent before `filterRequest`, the request-filtering callback set by library consumers, is asked, so the callback is not consulted about a mismatched request. Refusals are recorded as violations.